**Year-end appeals with /donor-and-funder-relations**

`/donor-and-funder-relations`, a Claude for Nonprofits skill used in Claude Cowork, can draft a year-end fundraising appeal. Share your gift records and one story from your program that the person in it agreed to share, and Claude bases the appeal on them. Then read the appeal for any figure or story that you didn't give Claude. If Claude can't cite a source for it, cut it.